Kicking, promoting, demoting and renaming participants are the admin actions that the Zoom Video SDK for Windows groups in one helper. To remove someone from the session an app calls `removeUser(user)`; to hand over the host role, `makeHost(user)`. Manager status is granted with `makeManager(user)` and taken away with `revokeManager(user)`, and a new name is set with `changeName(user, name)`. Each call yields a `bool`. The Zoom plugin's Windows API reference places them on `IZoomVideoSDKUserHelper`.